A hotel chain using a guest-messaging product has supplied its own bucket and encryption key, yet its bucket stays empty. The vendor is still sending the chain's Claude requests through the same Google Cloud project as every other client.

That routing breaks a rule of Enterprise Frontier Safeguards (EFS), in beta on Claude Models on Google Cloud (Google managed). When an end customer holds their own key and bucket, their Messages API requests must not use the project where the vendor saved its bucket. The vendor asks its account team to set up the projects that will send those requests. Such projects must have no EFS bucket set, and no other organization can use them for EFS. If these conditions aren't met, requests might fail, or the chain's retained data might never reach its bucket.